The owner of a garden center is wary of letting an AI assistant near his customer messaging. His worry is a half-finished text going out to subscribers, or a running program being altered, before he has agreed to it.

The Attentive MCP server, which connects an Attentive account to Claude and other AI assistants, addresses this with an instruction. According to its Claude marketplace listing, the server instructs AI assistants to request the user's confirmation in three kinds of situation: before creating or changing content, before scheduling sends, and before changing live programs.

For the garden center owner, editing a message, setting a send time and modifying a program that is already running all fall under that instruction. The listing words this as something the server tells the assistant to do, namely to ask him first.